**Delete File (Claude API, Files API)**

Delete File is an endpoint of the Claude API's Files API, documented in the beta API reference. Its job is to delete one file. The request pairs the HTTP method `DELETE` with a path that ends in the file's ID:

```
DELETE /v1/files/{file_id}
```

The placeholder `{file_id}` is replaced with the ID of the File being deleted, so each call targets a single file.